**A remote folder that Claude Desktop stopped allowing**

Researchers in a genomics lab connect Claude Desktop to a compute server over SSH. After an update, their project folder is no longer allowed, and the lab's sysadmin finds it listed as plain `work` in `allowedWorkspaceFolders`.

Claude Desktop v3.6556.1 (2026-10-22) tightened this managed key on SSH hosts. An entry is left out, and allows nothing, unless it is a full path for that host with no `..` in it. The sysadmin changes `work` to `~/work`. On a Windows host, the valid form is `C:\work`, not `\work`.

She also checks for links. A symbolic link listed inside another listed folder is left out too. If `~/work/data` is a link and `~/work` is listed, she lists the folder that the link points to.